A publisher's agent formats book manuscripts into chapters. Everything it needs is in the manuscript, so the editor-turned-developer running it doesn't want it looking things up online or pulling in web pages.

In Claude Managed Agents (beta), the agent toolset includes two web tools, web fetch and web search, and each can be disabled separately. They should be on only when the job needs the web, which this one doesn't. Using the Anthropic C# SDK, he adds an entry for each tool to the toolset's `Configs`, the list of per-tool settings:

```csharp
using Anthropic.Models.Beta.Agents;

var toolset = new BetaManagedAgentsAgentToolset20260401Params
{
    DefaultConfig = new() { PermissionPolicy = new BetaManagedAgentsAutoPolicy() },
    Configs =
    [
        new BetaManagedAgentsWebFetchToolConfigParams { Enabled = false },
        new BetaManagedAgentsWebSearchToolConfigParams { Enabled = false },
    ],
};
```

He then supplies `Tools = [toolset]` when calling `client.Beta.Agents.Create`. Both entries are needed to turn off both tools.